A recipe-coaching chatbot keeps sending its whole history to the Messages API, and the developer assumed Claude would condense old turns by itself. Nothing gets condensed, and long chats creep toward the context window limit.

Threshold compaction does this job: it summarizes older context once input tokens reach a trigger. On the Messages API it is opt-in, so it stays off until the request asks for it. Add an edit of type `compact_20260112` to `context_management.edits` and send the `compact-2026-01-12` beta header, because the feature is in beta. With the Python SDK and Claude Opus 5.6:

```python
import anthropic

client = anthropic.Anthropic()
messages = [{"role": "user", "content": "Plan my dinners this week"}]
response = client.beta.messages.create(
    betas=["compact-2026-01-12"],
    model="claude-opus-5-6",
    max_tokens=16000,
    messages=messages,
    context_management={"edits": [{"type": "compact_20260112"}]},
)
messages.append({"role": "assistant", "content": response.content})
```

Appending the response content carries any `compaction` block into later requests.